The infrastructure lead at an elevator maintenance company has one design preference for the host linking claude.ai to a service-history MCP server: the key that signs certificates should live somewhere other than that deployment.

In a Claude Enterprise MCP tunnel, the stack's proxy (`mcp-proxy`) needs a server certificate from a certificate authority (CA) that the tunnel trusts. There are three ways to provide it, and the engineer picks the first that fits. First on the list is **your own server certificate**, meant for cases where the CA key must stay out of the deployment. Both other options, your own CA and the setup token, place the CA key in the deployment.

The cost is ongoing work. The team creates a dedicated CA, issues the server certificate, and renews it themselves. The engineer also tells the Owner that no setup token is needed.